The tool-use id is the routing key for answers to subagent requests in Claude Managed Agents (beta) multiagent sessions. When a subagent's call is cross-posted to the primary thread, the client replies with `user.tool_confirmation`, which carries `tool_use_id`, or with `user.custom_tool_result`, which carries `custom_tool_use_id`. The server finds the right thread from that id. The incoming request also shows a `session_thread_id`, but the reply leaves it out.